Read and Send iMessages, an extension that lets Claude interact with the macOS Messages app, exposes four tools, which are the named actions Claude can call. The Claude marketplace listing gives them as:

- `send_imessage`
- `search_contacts`
- `read_imessages`
- `get_unread_imessages`

Using them to reach Messages or Contacts requires the user's explicit permission through macOS security prompts.